**Federation issuer endpoints in the Claude API: required credential**

The federation issuer endpoints belong to the Claude API's Organization endpoints and share the base path `/v1/organizations/federation_issuers`. Creating, listing, getting, updating and archiving an issuer all require an OAuth access token with the `org:admin` scope. That token can come from a workload identity federation (WIF) rule or from this login command:

```
ant auth login --scope org:admin
```

Admin API keys are not accepted on any of these endpoints.